**Not repeating last week's decisions**

Every Monday, a grants officer pastes the same paragraph at the top of a new conversation: use the short summary format, and treat the spring round as closed. He keeps the paragraph in a text file on his desktop.

In Claude Desktop on Claude for Government, a project's memory suits this need. Memory carries short notes between sessions, such as preferences and decisions. Chat conversations inside a project can read that project's memory, so notes kept there are available when he asks a quick question.

What matters is where he starts the conversation. He opens his grants project and begins the Chat conversation in it. Chat and Cowork use the same project list, so this is the same project he uses for longer Cowork tasks. The project is his alone, because projects are not shared between users.